# Worked example: computing a Pass@k rate for RAG retrieval

The Claude Cookbook contextual retrieval guide (September 13, 2024) evaluates retrieval in Python with a function named `evaluate_retrieval`. Every test query lists golden chunks, the chunks that a correct search should return, and Pass@k reports how many of them reach the top k results. The scoring loop for one query looks like this:

```python
chunks_found = 0
for golden_content in golden_contents:
    for doc in retrieved_docs[:k]:
        retrieved_content = (
            doc["metadata"]
            .get("original_content", doc["metadata"].get("content", ""))
            .strip()
        )
        if retrieved_content == golden_content:
            chunks_found += 1
            break
query_score = chunks_found / len(golden_contents)
total_score += query_score
```

A hit needs identical text once surrounding whitespace is stripped, so a near match earns nothing. The comparison reads `original_content` from the metadata if that key exists and falls back to `content`.

Take four hypothetical queries at k=5:

| Query | Golden chunks | Found in top 5 | Score |
|---|---|---|---|
| A | 1 | 1 | 1.0 |
| B | 2 | 1 | 0.5 |
| C | 1 | 0 | 0.0 |
| D | 1 | 1 | 1.0 |

The scores sum to 2.5. Dividing by four queries gives an average of 0.625, and multiplying by 100 gives a Pass@5 rate of 62.5%.

The helper `evaluate_and_display` repeats this for several k values (5, 10 and 20 by default) over a JSONL evaluation set and prints a table. It accepts either of the guide's database classes, `VectorDB` or `ContextualVectorDB`:

```python
results = evaluate_and_display(
    base_db, "data/evaluation_set.jsonl", k_values=[5, 10, 20], db_name="Baseline RAG"
)
```

Run on the guide's baseline (`voyage-2` embeddings from Voyage AI, cosine similarity, 9 codebases, 248 queries), this call reported 80.92% at k=5, 87.15% at k=10 and 90.06% at k=20.